In Python, `middleware` is the constructor parameter through which the Anthropic SDK's `Anthropic` client receives middleware, the functions that run around each HTTP request. Its value is a list, even for a single function. Several functions go into that same list, as in `Anthropic(middleware=[first, second])`.

```python
from typing import Any

from anthropic import Anthropic, APIRequest, APIResponse, CallNext


def logging_middleware(request: APIRequest, call_next: CallNext) -> APIResponse[Any]:
    print(f"-> {request.method} {request.url}")
    return call_next(request)


client = Anthropic(middleware=[logging_middleware])
```